For analysis and synthesis, the Remesh connector for Claude lets a user explore study results across four dimensions: topics, sentiment, poll statistics and audience segments. It can also pull verbatim responses and findings from one study or from many into summaries, briefs and reports. These documents are grounded in what participants actually said in their conversations on Remesh, the research platform that the connector links to.